**Where does `destroy = false` sit inside a Terraform `removed` block for Claude Tag?**

First time writing one. Does it go directly under `from`, and do I keep the original resource next to it?

**Answer:** Put it in a nested `lifecycle` block, and don't keep the resource: the `removed` block replaces the channel's resource block. The `from` argument names the resource address, meaning the type plus your label:

```hcl
removed {
  from = anthropic_beta_claude_tag_slack_channel.incidents

  lifecycle {
    destroy = false
  }
}
```

The change takes effect when you run `terraform apply`. Terraform then stops managing the Slack channel, which stays in Claude Tag. If the channel has `anthropic_beta_claude_tag_bundle_target` resources, give each the same treatment. The Claude Tag API is a beta for Claude Enterprise organizations only.